**What is this `~/.claude/security/` directory, and why did Claude Code run a package install?**

*It appeared right after I started using the security-guidance plugin. I thought plugins were just config files and needed nothing from the network.*

This plugin does some setup of its own. The first time the security-guidance plugin for Claude Code runs, it creates a Python virtual environment under `~/.claude/security/` and installs the Claude Agent SDK into that environment. The step needs two things on the machine: `pip` and network access. The SDK supports the plugin's agentic commit review, and when Claude Code uses a third-party provider such as Amazon Bedrock or Google Cloud's Agent Platform, the plugin's model-backed reviews depend on the SDK as well.